# Four misconceptions about the Java tool runner

The tool runner in Anthropic's Java SDK is a beta helper that executes tools for Claude and continues the conversation automatically. Newcomers often bring these assumptions to it.

**"I have to give the tool a name."** The SDK takes the name from the input class by snake-casing it. `CalculateSum` is presented to Claude as `calculate_sum`.

**"Strict mode needs a separate switch."** Definitions generated from an annotated class are marked `"strict": true` already. For `CalculateSum`, whose public fields are `double a` and `double b`, the schema types both as `number`, lists `"required": ["a", "b"]` and sets `"additionalProperties": false`.

**"The lambda can return a `String`."** Its return type is `BetaToolResultBlockParam.Content`. Text goes through `BetaToolResultBlockParam.Content.ofString()`, whether it is a number passed through `String.valueOf(...)` or JSON text from an application object that the lambda captures, such as a database client or an API wrapper.

**"Tools are a second argument to `toolRunner`."** In Java they sit inside the request parameters, one `addTool` call each:

```java
BetaRunnableTool calculateSum = BetaRunnableTool.of(
    CalculateSum.class,
    input -> BetaToolResultBlockParam.Content.ofString(
        String.valueOf(input.a + input.b)));

BetaToolRunner runner = client.beta()
    .messages()
    .toolRunner(MessageCreateParams.builder()
        .model(Model.CLAUDE_OPUS_5_6)
        .maxTokens(1024)
        .addUserMessage("What's 15 + 27?")
        .addTool(calculateSum)
        .build());

for (BetaMessage message : runner) {
    IO.println(message);
}
```

The constant `Model.CLAUDE_OPUS_5_6` selects Claude Opus 5.6. Two imports come from different packages: `MessageCreateParams` is in `com.anthropic.models.beta.messages`, and `Model` is in `com.anthropic.models.messages`.